**I follow staking and governance on Osmosis and Akash, and I've been wondering whether BlockchainQuery gives Claude anything for that. I think it has dedicated Cosmos tools?**

It does. Osmosis and Akash fall under the Cosmos protocol in BlockchainQuery, the Claude marketplace plugin for live blockchain data, and its listing shows six Cosmos tools. The three closest to your interests are `cosmos_get_staking`, `cosmos_get_validators` and `cosmos_get_governance`. The other three are `cosmos_get_balance`, `cosmos_get_transaction` and `cosmos_get_block`. Cosmos is the only protocol whose listed tools have staking, validators or governance in their names.